**Questions and Answers on the Content Moderation Cookbook's Results**

*What was evaluated?*
Anthropic's "Content policy enforcement with Claude" cookbook, in the claude-cookbooks repository, tests a pipeline that compiles a written policy into rules, extracts typed fields from each submission, and computes a verdict with a rule engine. The test set consists of 22 labeled samples across three domains.

*Which domains are they?*
Ad creatives serve as the worked example in `data/ad_creatives/`. Marketplace listings in `data/product_listings/` involve counterfeits, medical claims, off-platform payment and seller-tier rules. Comments and reviews in `data/ugc/` involve harassment, PII and spam.

*How did the pipeline score?*
The cookbook reports that it gets 21 of the 22 decisions right.

*What went wrong in the remaining case?*
The miss is a comment from a new account linking its own blog, which may or may not count as promotional. The cookbook describes it as "a genuinely borderline comment."

*What is the proposed fix?*
One field description in the schema, the developer-defined set of fields that submissions are read into, gets sharpened. The rules and the engine stay as they are.

*Where do the labels get their reliability?*
All companies and brands in the data are invented, and Pillow generates the creative images. The cookbook says this makes the ground-truth labels correct by construction.

*Is the pattern limited to these three domains?*
The cookbook says it is not tied to one kind of content and fits wherever content is checked against a written policy. Beyond the three domains it works end to end, it lists job postings, seller profiles, video and podcast metadata, and marketing copy going through legal or brand review.